**A developer asks:** We run several Anthropic federation rules, one per service. Does each need its own audience string for the SPIFFE tokens?

**Answer:** No. In Workload Identity Federation (WIF) with SPIFFE, the audience is fixed. Every workload that fetches a JWT-SVID (a SPIFFE identity issued as a signed JSON Web Token) to authenticate to the Claude API always requests `https://api.anthropic.com`. The `audience` matcher in each federation rule holds that identical value. What tells your services apart is the token's `sub` claim, which carries each workload's SPIFFE ID, and you write the rule to match that ID. Ten services therefore have ten SPIFFE IDs and one shared audience.